To get a credential that attributes a Zoom Meeting SDK bot to an attending user in one meeting, an app needs the OAuth scope `user:read:token` and an OAuth access token, obtained exactly as for a ZAK (Zoom Access Key) token. With the header `Authorization: Bearer {access_token}`, it calls `GET https://api.zoom.us/v2/users/me/token?type=onbehalf&meeting_id={meeting_id}` and receives JSON of this shape:

```json
{
  "token": "eyJ0eXAiOiJKV1QiLCJhbGciOiJIUzI1NiJ9..."
}
```

The partner-built Zoom plugin's bot-authentication reference (anthropics/knowledge-work-plugins) gives these steps for generating the OBF, or On-Behalf-Of, token.